**How a customer comes to know a linking error code**

A message arrives from a customer who cites an error code after trying to link. They were told to send it. In Claude Platform OAuth linked billing, which is in beta, a person whose organization already has a connection through a different user profile of the app is asked by `auth.claude.com` to get in touch with the developer, and this happens before any error redirect lands at the app. The code they are given is `user_profile_already_linked`.